Which balance drains first? Gareth's crossword-clue generator runs in a Claude Console organization that holds credits he bought and the monthly API credits from his linked Claude Max plan. He is about to raise his automatic top-up threshold above his purchased balance, reasoning that nothing will be bought while plan credits remain.

Half of that reasoning holds. An organization linked to a Max, Ultra, or Team plan spends included credits first and purchased credits afterward.

Auto-reload, the setting that adds credits to the purchased balance, ignores included credits entirely. It reloads when the purchased balance reaches the threshold, even if included credits remain. Gareth should therefore pick a threshold by comparing it with his purchased balance alone. Auto-reload is set on the Console's Billing page, `platform.claude.com/spending/billing`.